Kwame is the release manager for a food delivery service. The checkout system must be able to go back to its old version instantly if something breaks. A rewritten pricing engine is risky, and he wants to try it on a few customers first.

Both cases are covered by the example Kubernetes Operations skill in the plugin-dev advanced plugin example (enterprise-devops sample, anthropics/claude-plugins-official). For critical services that need instant rollback, it recommends blue-green deployment, which runs two complete environments. Kwame deploys the new version as green, tests it, switches traffic to green, and keeps blue for quick rollback.

For high-risk changes that need gradual validation, it recommends canary deployment, a gradual rollout to a subset of users. He deploys the canary version to 10% of traffic, monitors metrics and errors, increases traffic gradually, and then completes the rollout or rolls back.